**Our finance workbook leans on VBA macros and a few Power Query steps. Since Claude Sheets imports from Excel, all of that should carry over, right?**

No. Claude Sheets, the beta spreadsheet built into Claude, can import from Excel and export as .xlsx, but five Excel features aren't supported in it: macros, VBA, Power Query, DAX, and print layout. Your workbook depends on three of those. If the file has to stay in Excel, use Claude for Excel, which brings Claude to the files you already keep in that app. Claude Sheets covers common spreadsheet work and suits trackers, budgets, plans, and models that you and your team build and update with Claude, using cell formulas and over 250 functions.